# Questions and answers: which Claude Code version introduced it?

Claude Code 2.1.84 and 2.1.85 share a release date, March 26, 2026, so the version number is what separates their features. The command `claude --version` prints the installed version.

**When did Windows users get a PowerShell tool?**
It arrived in 2.1.84 as an opt-in preview for Windows. Version 2.1.85 then improved PowerShell dangerous command detection.

**Can a hook react to a new task?**
Yes. Version 2.1.84 added the `TaskCreated` hook, which fires when a task is created through the `TaskCreate` tool.

**Is there a way for admins to list the channel plugins they allow?**
The managed setting `allowedChannelPlugins`, added in 2.1.84, was made for this. It lets team and enterprise admins define a channel plugin allowlist.

**Can one rule or skill name several file patterns?**
Since 2.1.84, the `paths:` frontmatter of both rules and skills has accepted a YAML list of globs, which are wildcard file patterns:

```yaml
paths:
  - "docs/**/*.md"
  - "scripts/*.ps1"
```

**How does Claude Code find the authorization server for an MCP server that uses OAuth?**
MCP stands for Model Context Protocol. Version 2.1.85 changed MCP OAuth to follow Protected Resource Metadata discovery, defined in RFC 9728, to find the authorization server.

**Which minimum version covers everything above?**
Version 2.1.85 does. The PowerShell preview, the task hook, the channel plugin allowlist and glob lists were present in 2.1.84, while RFC 9728 discovery and the improved PowerShell dangerous command detection came with the later release.